**The client assertion and the federation JWT**

The client assertion is the JWT from your identity provider that a Linked billing (beta) back end sends to `auth.claude.com`. It must have exactly one audience: the app's **Expected audience**, found on its **Client authentication** tab. The federation JWT also comes from your identity provider but goes to federation, for the Claude API, and must carry your federation rule's audience. When the rule's audience is blank, the expected value is `https://api.anthropic.com`.